The Cloudflare Containers demo in anthropics/claude-quickstarts has a short list of prerequisites. It needs Node 20 or newer, a Cloudflare account with Containers enabled, version 2.0 or later of the `ant` CLI, and `jq`. It also needs Anthropic authentication, supplied in either of two ways: run the login command once, or export `ANTHROPIC_API_KEY` in the shell.

```sh
ant auth login
```